**Q: I live in Word all day. If I want Claude to redline an agreement, I'd have to copy the text out into a chat window and lose my tracked changes, wouldn't I?**

No. Anthropic presents Claude for Microsoft 365 to legal teams as working inside Word itself, on the view that "Word is where legal work gets done." According to its Claude for legal teams page, Claude handles full redlining with tracked changes without leaving the document. Document comparison and MSA-scale review are handled there too, also without leaving the document, so nothing needs to be copied out into a separate chat window.